An independent illustrator sees one of his Threads posts reach far more people than usual. He would like to know how those people came across it, so he opens the app's own analytics and finds a split of where viewers arrived from.

The skill `threads-discovery-sources`, included in Threads Insights - Automations.app, explains where users discovered Threads content. It carries one condition: it applies when native Insights, the analytics built into Threads, shows a source breakdown. The illustrator has such a breakdown in front of him, so his case meets that condition and the skill fits his question. Threads Insights - Automations.app is a Claude marketplace plugin made by Automations.app, and `threads-discovery-sources` is one of its six skills.